**How to call Claude on Bedrock from PHP or Ruby with a bearer token, and keep a record of the calls**

A bearer token lets a team reach Claude on Amazon Bedrock's `bedrock-runtime` endpoint without managing AWS credentials or IAM roles. These steps cover Anthropic's PHP and Ruby SDKs.

**Step 1: build the client and send a message.** In PHP, import the `Anthropic\Bedrock` namespace and call the static method `withApiKey`. The token is the first argument and the region is the second.

```php
<?php

use Anthropic\Bedrock;

$client = Bedrock\Client::withApiKey('your-bearer-token', 'us-west-2');

$message = $client->messages->create(
    maxTokens: 1024,
    messages: [
        ['role' => 'user', 'content' => 'Hello!']
    ],
    model: 'us.anthropic.claude-opus-4-6-v1',
);
echo $message->content[0]->text;
```

Ruby takes the same two values as the keyword arguments `api_key:` and `aws_region:`.

```ruby
require "anthropic"

client = Anthropic::BedrockClient.new(
  api_key: "your-bearer-token",
  aws_region: "us-west-2"
)

message = client.messages.create(
  model: "us.anthropic.claude-opus-4-6-v1",
  max_tokens: 1024,
  messages: [{role: "user", content: "Hello!"}]
)
puts message.content.first.text
```

Note the spelling difference: PHP writes `maxTokens`, while Ruby writes `max_tokens`.

**Step 2: turn on invocation logging.** Bedrock has an invocation logging service that records the prompts and completions from your usage. Enabling it gives neither AWS nor Anthropic any access to your content.

**Step 3: choose a logging window.** Anthropic's recommendation is to log activity on a rolling basis of at least 30 days. That history lets you understand how Claude is being used and investigate potential misuse.